`task:background` is a Claude Code keybinding action that backgrounds the current task. It belongs to the `Task` context. A context is the part of the app where a block of bindings applies, and `Task` is active while a task is running in the foreground. The action has two defaults: Ctrl+B, and the two-keystroke chord Ctrl+X Ctrl+B, pressed in sequence. To change them, edit a `Task` block in `~/.claude/keybindings.json`, which the `/keybindings` command creates or opens.